A developer who wants several Claude agents to search a repository for security flaws, with each finding checked independently before it reaches the report, can get that from the Claude Security plugin for Claude Code. Mapping the architecture, hunting for vulnerabilities and reviewing each finding is the default sequence when the target is an entire repository, and the work happens within a Claude Code session. One restriction applies to every run: the scanned code must be your own, or code you've been given permission to test.